Lena builds automation scripts for a logistics company. She ran two Claude Code instances in separate Git worktrees, which are complete project copies on their own branches. One added logging and the other added a subtract tool. Both touched `tools/math.py`, and the second merge into main stopped with a conflict. She expects to sort through the overlapping edits line by line.

Claude Code can resolve merge conflicts automatically, based on its understanding of the changes made in each branch. Lena asks it to change into the worktree directory, examine the latest commit, return to the root directory, merge the worktree branch, and handle any conflicts, using commands such as `git status` to list them.

To reuse those instructions, she saves them as a custom slash command, `merge_worktree.md` in `.claude/commands`.